During a workshop, instructor Rafael has three groups start agent tasks at once, yet his server handles only one at a time. He needs all three working together.

This is how the self-hosted Docker demo in Anthropic's claude-quickstarts repository is built: one poller serves one session at a time. The poller is the host process, `ant beta:worker poll`, that claims work items and runs an `--on-work` script for each. The `ant` CLI stops a work item as soon as that script returns, so `on-work.sh` stays attached to the session's container until it exits.

Concurrency comes from more pollers. Rafael runs the start script in as many terminals, or on as many hosts, as the number of concurrent sessions he wants, which here is three:

```sh
./start.sh
```

The self-hosted environment is a queue and spreads sessions across them.